**One message for new calls and finished background work**

Picture an agent on the Claude Messages API whose latest response requests two of your custom tools and also contains a `server_tool_use` or `mcp_tool_use` block that hasn't run. One custom tool is quick and the other takes minutes, while an older async job has just completed. All three answers fit in the same `user` message: a final result for the quick tool, a running result (`status: "running"`) for the slow one, and the late result for the older job. This is the async tools rule for responses whose `stop_reason` is `tool_use`.